**`MEMORY.md` truncation limits in Claude Code**

`MEMORY.md` is the memory index in Claude Code. Version 2.1.83, released on March 25, 2026, changed where that index is truncated. It already had a limit of 200 lines, and the release added a size limit of 25KB, so the index was truncated at 25KB as well as at 200 lines.